A legal-research assistant built on Claude Fable 5.1 holds sessions that last for hours. Its developer wants the shortened history to retain case names and open questions, and he assumes that this means writing his own summarizer.

Server-side compaction in the Claude API covers this: its `instructions` parameter takes his own summarization prompt.

One difference affects which kind he picks. Fable 5.1 is a model with preserved thinking, meaning its `thinking` blocks are bound to the conversation that produced them. On such models, threshold compaction with custom `instructions` summarizes without the earlier thinking. The summarizer of on-demand compaction (beta `compact-2026-09-04`, available on certain models and platforms) always reads it. If conclusions reached only in the reasoning should inform the summary, on-demand compaction is the kind whose summarizer sees them alongside his custom prompt.